**How to send a pull request to the Bedrock edition of Anthropic's Prompt Engineering Interactive Tutorial**

The Amazon Bedrock edition of the tutorial lives in the anthropics/courses repository on GitHub, and its CONTRIBUTING.md describes contributions by pull request as "much appreciated." A pull request proposes changes made in a fork, which is a contributor's own copy of the repository.

Preparation has three parts:

1. Work against the latest source on the *main* branch.
2. Look at pull requests that are open or were recently merged, since another person may have solved the problem already.
3. Open an issue to discuss any significant work. The maintainers give their reason directly: "we would hate for your time to be wasted."

Submission has six steps:

1. Fork the repository.
2. Modify the source, keeping to the specific change you are contributing.
3. Ensure that local tests pass.
4. Commit to your fork with clear commit messages.
5. Send the pull request and answer any default questions in the pull request interface.
6. Watch for any automated CI (continuous integration) failures reported in the pull request, and stay involved in the conversation.

The second step carries a warning about scope. A contributor who also reformats all the code makes it hard for the maintainers to focus on the change being proposed.

Expect a licensing question as well. The project's licensing is set out in its LICENSE file, and the maintainers state that they will ask each contributor to confirm the licensing of the contribution.